Every Friday, a language school's software writes progress summaries for each enrolled student, and teachers read them on Monday. The job currently loops through ordinary Claude API calls one at a time, paying full price for answers nobody opens for days.

The Batch API is the fit for work that can wait. It takes 50% off the cost, has no quality cost, and returns results within 24 hours. It counts among Claude Platform's free wins, the levers that cut spend without touching quality.

The deciding question is whether anyone needs the result sooner than a day. Friday's summaries do not, so they should be submitted as batch work, with the schedule allowing the full 24 hours. The school's live conversation practice, where a student waits for each reply, stays on regular requests.